Respiro's initial MVP (minimum viable product) was based on React Native. That version of the stress management app became problematic because its creator, Kostiantyn Vlasenko, did not have an Android phone to test on. He then used Claude Code to rewrite the app in Swift from scratch, which took a few hours, according to Anthropic's profile of May 1, 2026.